**Q: An `agent.custom_tool_use` event showed up on my Claude Managed Agents stream. Can my Ruby handler dispatch straight to the function by name?**

A: Not yet. That event is how a custom tool call reaches your client, and the first thing to do with it is read `event.evaluated_permission`. Nothing should execute before that check.

If the value is `ask` (compared in Ruby as the Symbol `:ask`), the call has to be confirmed before you run the tool. If it is `deny`, there are two things to avoid: running the tool, and sending an answer. A denied call gets no `user.custom_tool_result` event, not even one explaining that it was blocked.

Only a permitted call proceeds to execution, after which you report its output with a `user.custom_tool_result` event through `client.beta.sessions.events.send_`.